**Q: I'm new to the Claude Agent SDK. I defined a few subagents, so do I now need to write routing logic that picks which one handles each request?**

You don't have to. Claude decides automatically when to invoke a subagent, and it bases that decision on the task and on each subagent's `description` field, the natural language text in its `AgentDefinition` that says when to use the agent. Take a `performance-optimizer` subagent described as "Performance optimization specialist for query tuning": it fits a prompt about optimizing queries.

Because the description is what Claude matches against, put your effort there. Write descriptions that are clear and specific so that Claude can pair each task with the right subagent.